**Fixed reasoning allowance or Claude's own judgment**

A developer at a tutoring company sends Claude both simple arithmetic and long proofs. He has written a rough classifier that guesses how much reasoning each question deserves, and it often guesses wrong.

The `thinking` parameter of the beta Messages API (`POST /v1/messages`) gives him two approaches. With adaptive thinking, Claude decides when and how much to think, so the classifier can go:

```json
{"max_tokens": 8000, "thinking": {"type": "adaptive"}}
```

With manual extended thinking, he sets the allowance himself in `budget_tokens`, which must be at least 1,024 and less than `max_tokens`:

```json
{"max_tokens": 8000, "thinking": {"type": "enabled", "budget_tokens": 4000}}
```

Thinking tokens count toward the `max_tokens` limit, so he should leave room for the answer. He also needs to check his model, since the accepted `type` values depend on the model.